**Code review: recovery call for a Claude Opus 5.6 conversation (Python SDK)**

The pull request handles the Claude API's prefix check, which invalidates a thinking block when the `system`, `tools`, or messages before it changed. The author added this call for conversations that already hit the 400 error:

```python
response = client.beta.messages.create(
    model="claude-opus-5-6",
    max_tokens=16000,
    thinking={
        "type": "adaptive",
        "block_binding": {"prefix_mismatch_behavior": "drop_block"},
    },
    messages=messages,
    betas=["thinking-binding-controls-2026-08-01"],
)
transformations = response.input_transformations or []
```

Here `client` is `anthropic.Anthropic()` and `messages` is the stored history.

**The call is correct.** It uses the beta client, nests the setting under `thinking` and `block_binding`, and lists the required beta header.

**The proposed test proves little.** The author plans to run it with a single user message. A first turn sends no thinking back, so `input_transformations` will be empty. Use a history that contains a thinking block.

**One suspected cause can be dismissed.** The description blames moving `cache_control` markers each turn. Those markers only indicate where to cache, Claude doesn't read them, and the prefix check disregards them.

**The second suspect needs a closer look.** The description also mentions a new tool. If it has `defer_loading: true` and nothing has referred to it, it hasn't entered Claude's context and isn't a change. A new tool without that flag alters `tools`, which the check does compare, so confirm how it was defined.